**Evoke Security and the Claude Compliance API**

Evoke Security provides runtime threat detection and response for AI agents, and its coverage includes Claude Code and Cowork. Through an integration with Anthropic's Claude Compliance API, Evoke extends that coverage to the Claude Enterprise conversation layer. Chats, files, projects, and activity events are joined with endpoint telemetry inside Evoke's detection and response platform. The Compliance API is the interface that lets security platforms monitor Claude activity, and Evoke has a setup guide for connecting to it.